# How to convert a Python request on Claude Sonnet 4.6 to adaptive thinking

This procedure moves a Claude Messages API call from extended thinking, which uses a fixed token budget, to adaptive thinking, where an effort level controls how deeply Claude reasons. It uses the Anthropic Python SDK.

The starting request carries a budget of 10000 tokens:

```python
client = anthropic.Anthropic()
prompt = "A $120 jacket is 25% off. What do I pay with 8% tax?"

response = client.messages.create(
    model="claude-sonnet-4-6",
    max_tokens=16000,
    thinking={"type": "enabled", "budget_tokens": 10000},
    messages=[{"role": "user", "content": prompt}],
)
```

1. Delete `budget_tokens` from the `thinking` object.
2. Change `type` from `"enabled"` to `"adaptive"`.
3. Add `output_config` with an `effort` value.
4. If your betas include `interleaved-thinking-2025-05-14`, take it out. Interleaved thinking, meaning thinking between tool calls, comes with adaptive thinking and needs no beta.

The finished request looks like this:

```python
response = client.messages.create(
    model="claude-sonnet-4-6",
    max_tokens=16000,
    thinking={"type": "adaptive"},
    output_config={"effort": "high"},
    messages=[{"role": "user", "content": prompt}],
)
```

The `"high"` above is an example value and should not be read as a conversion of 10000 tokens. Begin with the effort level recommended for your model, then compare levels on your own evaluations and keep the one those results support.

Expect a prompt cache miss on the first request that uses the new settings. Thinking settings form part of the cached prompt, so changing them means the earlier cached prompt no longer matches.

Finally, look at `max_tokens`. The value has to hold the thinking and the answer together. When responses stop with a `stop_reason` of `max_tokens`, either increase that limit or pick a lower effort level.